Claude Code and other agentic coding tools can generate documentation from a single command or text prompt, according to Anthropic's Code Modernization Playbook. The playbook presents this ability under knowledge preservation, one of the four returns on code modernization that it identifies. The generated documentation, it says, provides new developers with the context they need to understand and maintain systems effectively.